**Code review: a token rotation script for an MCP tunnel**

A teammate proposed this script for rotating the tunnel token of a Claude Platform MCP tunnel (research preview), deployed on Docker Compose with programmatic access:

```bash
export ANTHROPIC_FEDERATION_RULE_ID=fdrl_...
docker compose run --rm setup
docker compose up -d cloudflared
```

**The version is never bumped.** The setup binary refuses to rotate while the integer in `--token-version` stays the same. Increment it in the `setup` service command, for example from `--token-version=1` to `--token-version=2`. Make the change in `docker-compose.yaml`, not as a command-line argument, so that it persists for future runs of setup.

**Identifiers are missing.** The setup component authenticates with Workload Identity Federation and also needs `ANTHROPIC_ORGANIZATION_ID` and `ANTHROPIC_IDENTITY_TOKEN`. The latter is an OIDC JWT, and the one from install will have expired, so mint a fresh one. Add `ANTHROPIC_WORKSPACE_ID` (`wrkspc_...`) if the federation rule is scoped to a workspace, and add `TUNNEL_ID` (`tnl_...`) only if you set it at install.

**The new token isn't loaded.** Export `TUNNEL_TOKEN` again from `data/tunnel-token` before bringing up cloudflared.

After the `docker-compose.yaml` edit, the corrected script reads:

```bash
export ANTHROPIC_FEDERATION_RULE_ID=fdrl_...
export ANTHROPIC_ORGANIZATION_ID=00000000-0000-0000-0000-000000000000
export ANTHROPIC_IDENTITY_TOKEN=...   # freshly minted

docker compose run --rm setup

export TUNNEL_TOKEN=$(sudo cat data/tunnel-token)
docker compose up -d cloudflared
```

The author also asked whether to add a cleanup step that revokes an API token. None is needed: federation-based authentication leaves no API token to revoke.